"Why do I only ever see twenty?" asked a data analyst at a retail chain. She knew her organization had more Claude Tag Bundles than that, yet her nightly export always stopped at twenty rows.

The cause was a default. On the Claude API's beta List Bundles endpoint, `GET /v1/organizations/claude_tag/bundles`, the optional `limit` query parameter sets how many items come back per page, and it defaults to 20. It takes an integer from 1 to 100, so she raised it to the maximum:

```bash
curl "https://api.anthropic.com/v1/organizations/claude_tag/bundles?limit=100" \
    -H 'anthropic-version: 2026-10-21' \
    -H 'anthropic-beta: experimental-claude-tag-2026-10-21' \
    -H "Authorization: Bearer $ANTHROPIC_API_KEY"
```

A single page cannot hold more than 100 Bundles. If her organization has more than that, the export still has to request further pages by passing each response's `next_page` value as the `page` parameter.